**Claude Tag talks about repositories that the GitHub App "reaches". What decides that set, and is it different on GitHub Enterprise?**

The App's installation decides it. The GitHub App reaches the repositories that its installation covers, and a repository outside that coverage isn't reached, even if it belongs to the same GitHub organization. The rule is identical on github.com and on a GitHub Enterprise host that's set up in claude.ai.

This matters in two places for Bundles in the Claude Tag API (a beta for Claude Enterprise organizations only). A wildcard entry like `owner/*` names only the repositories that the App reaches in that organization. An added entry that names one repository is accepted only if the App reaches that repository.